**Q: A colleague told me that every keyword argument gets renamed when you move from Text Completions to Messages in the `anthropic` Python SDK. Is that so for the output limit and the stop strings?**

It is true for one of the two. When you port `client.completions.create()`, which 1.x removes, to `client.messages.create()`, the output limit `max_tokens_to_sample=` becomes `max_tokens=`. The `stop_sequences=` argument carries over unchanged.

```python
message = client.messages.create(
    model="claude-opus-5-6",
    max_tokens=256,            # was max_tokens_to_sample=256
    stop_sequences=["END"],    # unchanged
    messages=[{"role": "user", "content": "List three rivers, then write END."}],
)
```

Sampling arguments need separate handling: `messages.create()` in 1.x no longer accepts `temperature`, `top_p` or `top_k`, and passing one raises a `TypeError`.